**Q: For a quick staging test, can I leave `match` blank so my Anthropic federation rule trusts anything our identity provider signs? I'll tighten it later.**

That rule can't be saved. In Workload Identity Federation for the Claude API, the `match` block holds the checks an incoming JWT has to pass, and Anthropic rejects a block with no matchers. Adding only `audience` doesn't fix it, because an `audience`-only block is rejected as well. The restriction exists to stop rules that would accept every token an issuer produces.

Populate at least one of `subject_prefix`, `claims` or `condition`. For staging, a subject check on the test workload is enough to make the block valid, and `audience` can sit alongside it:

```json
{
  "subject_prefix": "staging-worker",
  "audience": "claude-staging"
}
```